Four backend languages coexist at a hotel group, and each team wants Claude to write a lengthy staff operations manual for its brand. A Python prototype sets `max_tokens=300_000`, but the engineer porting it to Go needs the name that her SDK uses.

The setting is the same output cap under a different spelling. The Go and C# SDKs call it `MaxTokens`. The Java and PHP SDKs call it `maxTokens`. Python keeps `max_tokens`.

Whatever the language, the value of 300,000 depends on extended output, a beta feature that works only on the Message Batches API. Each team sends the `output-300k-2026-03-24` beta header, which raises the cap from 128,000, and chooses a model that has a batches ceiling in the output limits table, such as Claude Opus 5.5. Requests above 128,000 output tokens fail on Claude Opus 5.6 and Claude Sonnet 5.6 despite the header.